**Q: Doesn't the Business Overview on the S&P Global M&A tear sheet just reuse the Capital IQ company description?**

It does not. The IB/M&A reference of S&P Global's tear-sheet skill (anthropics/financial-services) states: "This is a pitchbook paragraph, not a CIQ summary." CIQ is S&P Capital IQ, and Claude is told not to paste the description from the data tools. It rewrites the overview in 4-6 sentences of confident, specific prose that do four things:

- characterize the revenue model (recurring vs. transactional, subscription vs. license)
- name the customer base at scale, as in "serves 80% of Fortune 500 banks"
- identify competitive moats by name
- frame the growth vectors that would matter to a buyer or seller

The aim is for a banker to grasp the company's strategic positioning immediately.